A 1-hour cache write on the Claude API is priced above a 5-minute cache write. List prices in USD per million tokens for two models:

| Model | Input | 5-minute write | 1-hour write | Cache read | Output |
| --- | --- | --- | --- | --- | --- |
| Claude Opus 5.5 | $4 | $5 | $8 | $0.20 | $20 |
| Claude Sonnet 5.5 | $2 | $2.50 | $4 | $0.10 | $10 |

The price of reading from the prompt cache varies by model, so neither read figure applies to every Claude model.